**Decision guide: who continues a stopped turn on a Go SDK message thread?**

In the Anthropic Go SDK, a message thread (beta) is a conversation kept on the server. A turn on it can stop early, and resumption, which needs the `resumption-2026-10-08` beta with `Resumption` enabled, lets that turn continue. There are three ways to continue it.

**Your code calls `Send` with no messages.** Choose this when you want to decide which tool calls run. Finish the turn with `Send`, then find its calls in `thread.Messages()` and answer them yourself.

**A new tool runner.** `thread.NewToolRunner(tools)` runs the tool loop over the thread. A runner that stopped at an unfinished turn is continued by creating a new one. This choice fits when every pending call should execute, because the resuming runner also runs the turn's earlier tool calls. Those calls are not in the message the runner returns, and they include calls at which an earlier runner stopped with `break`. If you used `break` to keep a call from running, a resuming runner will run it anyway, so use `Send`.

**The thread itself.** With `betaresumption.WithResumes` or `ResumeIf` on the client, the thread resumes without a call from you. Check your middleware before picking this option. It runs again on each resume, and the API rejects most body edits that change from request to request, such as a timestamp placed in `System`.